Mei bundled a database migration, new endpoints and their tests into one pull request. An automated evaluation behind the sign-off check stopped without answering, and the explanation said that the run had reached its budget.

That explanation appears under **Classifier results** in Claude's comment on the pull request. It belongs to Claude Approvals, the GitHub check that reports who still has to approve, and it lists each classifier run's state along with the reason for a missing answer.

For a run that reached its budget, Mei has two options. She can split the pull request, for instance by sending the migration separately from the endpoints. She can also raise the classifier's `time` or `cost`. Those values have a maximum, so raising one is possible only while it is still under that maximum. With both already at their maximums, splitting is the option that remains.